About one row in every few dozen is missing from the results of a car-owner's-manual assistant's eval. The developer traces the gaps to the Claude call that grades each answer. Its prompt ends with "respond with only JSON", and the parser fails whenever the explanation quotes a dashboard message such as "check tire pressure".

Unescaped quotes in the explanation break free-text JSON often enough to matter, so the prompt instruction is the weaker option. The Claude API feature that fits is structured outputs: the judge request passes a JSON schema in `output_config.format`, here describing a score and a short explanation. With a schema, the parse is deterministic when the response's `stop_reason` is `end_turn`. That guarantee is tied to `end_turn`, so the grading script should check `stop_reason` before treating the parsed score as valid.